**Reviewing what already happened in a Claude Managed Agents session**

A stream opened on a Claude Managed Agents (beta) session delivers only events emitted after it opens, so it cannot show earlier activity. To look back over the session's whole event history, list the events instead. In the Python SDK, the call for this is `client.beta.sessions.events.list(session.id)`. Loop over `.data` on the result and read fields such as `type` and `processed_at` from each entry.

```python
history = client.beta.sessions.events.list(session.id)
for event in history.data:
    print(f"[{event.type}] {event.processed_at}")
```